A subtitle-translation tool written in Rust sometimes reports a job as done with half the lines missing, and sometimes quits with an error mid-job. Both symptoms trace to its read loop over a Managed Agents session (beta), where events arrive as server-sent events (SSE):

```rust
while let Some(event) = stream.try_next().await? {
    // handle the event
}
```

This stream can be cut short in two ways before the agent's turn is over. It can simply end, so the loop exits quietly, or `try_next()` can fail, so `?` returns early. Neither means that the agent finished; a turn's end shows up as an idle event whose stop reason isn't `requires_action`, or as a terminated event.

Recovery is identical for both. With `events` being `client.beta().sessions().events()`, reopen using `events.stream(&session.id)`, catch up from `events.list(&session.id).auto_pager()`, and skip event IDs already handled.